Hannah administers the GitHub organization of a retail company, where workflows may run only actions that appear on an approved list. A product team asks her to clear the way for its new AI security scan, and she wants to know what goes on the list.

The prerequisites of the Claude Security GitHub Action, the CI form of the Claude Security plugin for Claude Code, cover her case. An organization that allows only listed actions must also allow these three:

- `anthropics/claude-code-action`
- `oven-sh/setup-bun`
- `actions/upload-artifact`

None of the three names appears in a `uses:` line of the sample pull request workflow, which shows only `actions/checkout@v5` and `anthropics/claude-plugins-official/plugins/claude-security`. Reading the team's workflow file alone would not have given Hannah the full list. The step applies only where the organization restricts actions in this way.